**The six event types in a Claude API stream**

A streamed response from the Claude API arrives as a series of events. Six stream event types describe it: three concern the message as a whole, and three concern content blocks, which are the units of content inside a message, such as text or a `tool_use` block.

The message-level events are `message_start`, `message_delta` and `message_stop`. A stream begins with `message_start`, which fires once and contains message metadata. Updates that apply to the message as a whole come in `message_delta`, which contains the `stop_reason` and usage information. An application that tracks token usage at the event level looks there. At the end, `message_stop` fires once to signal that the message is complete.

The block-level events are `content_block_start`, `content_block_delta` and `content_block_stop`. When a text or `tool_use` block begins, `content_block_start` announces it. Each token or chunk then arrives as a `content_block_delta`, an incremental content update. Once the block finishes, `content_block_stop` marks it complete.

In the Python SDK, passing `stream=True` to `messages.create()` gives the raw event iterator, which is a direct way to watch these types go by:

```python
for event in client.messages.create(
    model="claude-opus-5-6",
    max_tokens=64000,
    messages=[{"role": "user", "content": "Write a story"}],
    stream=True,
):
    print(event.type)
```

This form does no final-message accumulation. Code that wants assembled text, tool inputs and usage should use the `client.messages.stream()` helper and its `get_final_message()` method.